**Q: My understanding is that a lower frame rate and fewer colors both shrink a GIF, and that Anthropic's Slack GIF skill gives ranges for them. Have I got that right?**

Yes on both counts. The slack-gif-creator skill in the anthropics/skills GitHub repository lists a frame rate of 10-30 FPS (frames per second) and notes that lower values produce a smaller file. For the palette it lists 48-128 colors, and fewer colors likewise mean a smaller file size.

A third parameter concerns length: the skill says to keep duration under 3 seconds for emoji GIFs. That limit is stated for emoji GIFs specifically. The skill's own workflow example sits at the low end of both ranges, with `fps=10` and `num_colors=48`.